**How can I check after the fact whether my agents stayed within their limits? Some of my logs come from the Messages API and not from Managed Agents.**

The Claude Managed Agents cookbook `CMA_agent_security_review.ipynb` builds a review system for finished agent sessions, and it works with logs from Managed Agents, the Messages API or the Agent SDK. You begin by describing each agent's limits. The logs are then turned into transcripts, and Claude reviews each session in a dynamic workflow. What comes out is a ranked report with quoted evidence. The notebook is one of the applied cookbooks in the `managed_agents` folder of the anthropics/claude-cookbooks repository.